To imitate a business owner in writing, Claude is asked to capture ten things. Two concern the edges of a message: the exact greeting and the exact sign-off, down to full or first name only. Three are mechanics: sentence length, contractions and how often exclamation marks appear. The rest are directness (whether the ask lands in line 2 or line 6), the owner's words for their own service, regionalisms and trade slang, formality (first names, titles or neither), and never-dos, which no sample contains. The list belongs to `voice-profile.md` in Anthropic's Small Business plugin.